Leaving a Claude Code session open for 15 minutes won't bring back a plugin's stdio MCP server that was skipped after a recent connection failure. That session keeps working, minus the server's tools. The automatic retry happens only at the start of a new session or `claude -p` run, once 15 minutes or more have passed since the latest failed connection. This is what "retries automatically in 15 min" refers to in the `Skipping connection (recent failure cached...)` message.